Raw HTTP requests and cURL commands are the reference material Claude receives when it helps add Claude API calls to a C++ program, a Swift app or a Rust tool. Language-specific SDK documentation isn't loaded for these projects, because none of the three is a supported language. The behavior belongs to the `claude-api` skill, the Agent Skill bundled with Claude Code, which uses cURL/raw HTTP examples as its answer for unsupported languages.